**Q: Okay, this is driving me a bit mad. I ask for a cloud recording in my Zoom Video SDK Windows app and it just doesn't begin. When am I supposed to kick it off?**

Start it once the `onSessionJoin` callback has fired. The Windows Video SDK cloud recording guide in the partner-built Zoom plugin (anthropics/knowledge-work-plugins) attributes a recording that doesn't start to the session not being fully joined. Its fix is to wait for `onSessionJoin`, a callback on your `IZoomVideoSDKDelegate` subclass, and start the recording from there. In the guide's snippet, `recordingManager` points to its `RecordingManager` wrapper, whose `StartRecording()` method calls `startCloudRecording()`:

```cpp
void onSessionJoin() override {
    // Safe to start recording now
    recordingManager->StartRecording();
}
```